**Create Agent on Amazon Bedrock: URL and headers**

Create Agent is the beta call that creates a Claude Managed Agents agent on Amazon Bedrock. A curl request for it sends a POST with a JSON body to the URL below, where `$AWS_REGION` is a shell variable for the AWS Region, along with three headers for the content type, the API version and the beta.

```
POST https://bedrock.$AWS_REGION.amazonaws.com/anthropic/v1/agents
Content-Type: application/json
anthropic-version: 2026-10-21
anthropic-beta: managed-agents-2026-04-01
```